Noor, a Linux administrator at a research institute, made `/etc/claude-code/managed-settings.json` readable by root only. Claude Code still launches for everyone, but her rules have stopped applying.

This is how Claude Code handles a managed settings file, drop-in file, `managed-settings.d/` directory, or MDM profile that exists but can't be read, when no admin source supplies a policy. If the operating system denied the read, as with her root-only file, every session starts without that source's policies. The failure is recorded in `/status` and `claude doctor`, and a non-interactive run with `-p` also prints it to stderr.

Other read failures are treated differently. An I/O error, for example, makes every session exit at startup with a message to contact an administrator. Noor loosens the permissions so developers' sessions can read the file.